**Q: Can Claude Tag suggest work by itself, or does it only do what someone asks? I keep hearing about a "north star."**

It can propose work by itself. For proactive or scheduled work, tell Claude Tag what it owns and where you make the decisions.

A north star is one way to set this up. A person writes a single ambitious, measurable goal, posts it in a channel that Claude reads, and pins it there. From then on, Claude in that channel can propose work toward the goal on its own. The goal comes from a person, and there is just one of it.